One computer use declaration works across Claude Fable 5.1, Claude Fable 5.2, and Claude Mythos 5.2, so an integration can adopt it while still running on Claude Fable 5.1. The older option doesn't carry over: `computer_20251124` with the `computer-use-2025-11-24` beta header is valid on Claude Fable 5.1, yet the two 5.2 models answer it with a 400 `invalid_request_error` everywhere except Amazon Bedrock. The form that all three models take, and the migration target, is the `computer_toolset_20260801` toolset.